# Design note: an internal summary of archived deployments

**Goal.** Our cleanup tool archives Claude Managed Agents (beta) deployments through the Claude API and prints a short summary of each one, so that a teammate can see what the deployment was set up to do. A deployment is a configured instance of an agent.

**Data available.** When `POST /v1/deployments/{deployment_id}/archive` succeeds, the status is 200 and the body is a `BetaManagedAgentsDeployment` object, so the tool builds its summary from that reply. The sample object that we design against contains `id`, `agent`, `archived_at`, `async_tools`, `created_at`, `description`, `environment_id`, `initial_events`, `metadata`, `name`, `paused_reason`, `resources`, `schedule`, `status`, `type`, `updated_at`, `vault_ids` and `budget`. Its `type` is the string `"deployment"`.

**Showing the task.** The summary prints `name` and `description`, then looks through the `initial_events` array for user messages. Such an event has the type `user.message` and a `content` array of blocks:

```json
{
  "type": "user.message",
  "content": [
    { "type": "text", "text": "Compile yesterday's orders into report.md." }
  ]
}
```

The tool prints the `text` value of each block whose type is `text`.

**Showing the budget.** A `budget` can be a limit with a `max_list_cost`:

```json
{
  "type": "limit",
  "max_list_cost": { "amount": "2500", "currency": "USD" }
}
```

Two details shape the formatter. The `amount` arrives as a string, so it is parsed to a number first. Its unit is cents, so the number is divided by 100, and this limit is displayed as $25.